# Briefing: The Forward-Looking Parts of a Competitive Brief

Several parts of the competitive-brief skill, in the product-management plugin of Anthropic's anthropics/knowledge-work-plugins repository, concern what could happen next and how a team might respond.

One is the category of adjacent competitors, defined as products that do not compete today but could. A company with similar technology, customer base or distribution could expand into the team's space. A larger platform could add the product's functionality as a feature. A startup attacking a niche could grow into the core market.

The Threats section of the brief asks four questions:

- Where are competitors investing heavily?
- What competitive moves could disrupt our position?
- Where are we most vulnerable?
- What would a "nightmare scenario" competitive move look like?

The Opportunities section, which comes just before Threats, also has four lines of inquiry. Claude is told to consider gaps in competitor offerings that the team could exploit, things customers ask for that no one provides well, bets by competitors that the team disagrees with, and market shifts that could advantage the team's approach.

Strategic Implications follows both sections and ties the analysis back to product strategy. It covers what the team should build, accelerate or deprioritize based on the analysis, and where it should differentiate versus achieve parity. It also covers how positioning or messaging should be adjusted and what the team should monitor going forward.